**Q: If I mistype the agent name in `claude --bg --agent`, Claude Code just runs the default agent, right?**

Not since v2.1.191. From that Claude Code release, `claude --bg` with an `--agent` name that matches none of your subagents failed the launch. The background session exited immediately with this error instead of running with the default agent:

```
--agent '<name>' not found
```

Agent selection reached agent view earlier. In v2.1.157, `claude agents` began accepting `--agent`, and sessions dispatched from agent view began honoring the `agent` setting. Agent view is the research-preview screen for dispatching and managing background sessions, which keep running without a terminal attached.